**I'm new to this kit and trying to follow its toml example. Did the audit flag anything about the place where `dump_sections` calls itself, and what was the translation supposed to do there?**

It did. In Anthropic's code-migration-kit-with-claude-code, the first dogfood run migrated toml 0.10.2 from Python to TypeScript, and skeptic round 1 audited the run's inventory rows. That audit found that the recursive `dump_sections` call at `encoder.py:203` passes raw list elements. The notes call for two things at that site in the translation: a cast, and a `TODO(port)` marker. The same marker was required for the divergence found on the encoder.py:197 row, so `TODO(port)` appears twice in the round's notes.